"We've got three weeks, that's plenty," says the manager of a community health clinic when a foundation notice arrives. Her bookkeeper is less sure, remembering how long the last application waited on other people.

The bookkeeper's doubt matches the advice in Anthropic's Small Business plugin. The go/no-go reference of its grant-rfp-writer skill says to count backwards from the submission deadline rather than forwards from today. The count should include the steps that are not writing: signature routing, a partner's letter of support, and an audit copy someone has to find.

The reason it gives is that "A three-week window is not three weeks of writing time." The clinic starts from the due date, subtracts the days those three tasks will take, and treats what remains as the real time available for drafting before deciding whether the deadline is reachable.